**Closing the gap between analyzing a form and filling it**

A form-filling workflow that jumps from analysis straight to execution gives no chance to inspect Claude's intended edits. To fix that in an Agent Skill for PDF forms, have Claude write those edits to a file and have a script validate the file first. The sequence then reads analyze → create plan file → validate plan → execute → verify. The intermediate plan file in this design is named `changes.json`.